Changing the model in Claude Code is the second remedy, to be used only if more effort did not fix the problem. The effort level sets how hard the model works, so a model that knew enough but did not try hard enough has an effort problem, and so does one that knew enough but worked too hard. When effort changes are not helping and you are not on the most capable model, the chosen model probably lacks the knowledge or capability for the task.